Before any media arrives from a Zoom RTMS stream, the client has to tell Zoom it is ready, and that message, Client Ready (`msg_type` 7), goes to the signaling WebSocket rather than the media one. Four messages come first. On signaling, the client sends `msg_type` 1 and gets `msg_type` 2, which carries the media server URL. On the media WebSocket at that URL, it sends `msg_type` 3 and gets `msg_type` 4. The partner-built Zoom plugin for Claude gives this handshake order in its RTMS lifecycle document.